**Three paths after a risk analysis**

Once a project's risks have been analyzed, a scientist can keep it, reshape it or leave it. Keeping it means de-risking (Option A): high-risk assumptions get tested early, complementary approaches are added and multiple-candidate strategies are designed. Reshaping it means reframing (Option B) through an adjusted scope with impact maintained, a changed biological system or a modified technical approach. Leaving it means choosing another project (Option C). These options make up Revised Project Plan, the eighth phase of the risk assessment skill in Anthropic's Bio-Research plugin.